# Glossary: terms in the Create in AWS step of EFS storage

The terms below appear when an organization connects an Amazon S3 bucket as customer-owned storage for Enterprise Frontier Safeguards (EFS), which is in beta on Claude Platform.

**Create in AWS.** The step of the Claude Console's **Connect storage** dialog where all three ways of creating the AWS resources begin: deploying a CloudFormation stack, applying a Terraform file, or using your own tooling with the CloudFormation template as the model.

**`RoleDigest`.** A 20-character value that is already part of the dialog's CloudFormation deploy command.

**`anthropic-storage-<RoleDigest>`.** The only stack name the CloudFormation template accepts. Run the prefilled command exactly as shown. Output of `Successfully created/updated stack` with this name means that the deploy worked.

**Your own tooling.** The option that displays the external ID and the role ARNs. The template comes from the **CloudFormation** option, and every setting must be copied from it, since the Console's **Test setup** check compares parts of your setup with it. Its `${…}` placeholders take your values, with `aws` as the partition.

**Seven-role file.** The setup file that the dialog currently provides, which creates seven IAM roles. A new bucket uses this file and no other.

**Fixed-name roles.** Roles such as `anthropic-efs-ingest`, created by an earlier setup file. A fixed-name setup that passed **Test setup** stays untouched, and so does its storage destination. Applying a seven-role file in its Terraform folder deletes those roles and ends Anthropic's access.

**"Test setup says that Anthropic could not assume the verify role."** The customer-owned storage troubleshooting entry to read if you already ran the earlier, fixed-name file.